**How do I find out which reasoning the Claude API is actually discarding in my conversations? Honestly, I'm not even sure the check is on.**

Use `drop_block_probe.py`, a Python 3 script in the preserved-thinking migration workflow. Preserved thinking is the check, on models like Claude Fable 5.1 and Claude Mythos 5.2, that a replayed `thinking` block still matches the conversation before it. The probe replays a captured conversation with the preserved-thinking controls turned on, then records what the API dropped and why, both per turn and per conversation.

For your second doubt, run it with `--self-test`. That option sends three requests to prove the check is running, and it exits non-zero when the check is not.